**Spotting a runner restart loop from claude.ai**

A stream of fresh runners that never take any work is the sign of a restart loop in a Claude Code self-hosted environment (public beta, Team and Enterprise plans). Runners execute cloud sessions in your network, and this pattern means your supervisor is relaunching one repeatedly. You can watch for it in the admin settings: go to claude.ai/admin-settings/cloud-environments, which is the **Cloud environments** page, open the environment, choose **Activity**, and switch to the **Runners** view.